**Does a custom summarizer have to be replaced?**

No: a product that condenses older turns itself can keep doing so on the Claude API, even though the summary changes the history in front of the remaining `thinking` blocks. Two handling options exist: strip thinking from the turns being kept, or accept a planned drop under the `thinking-binding-controls-2026-08-01` beta with this fragment:

```json
"thinking": {
  "block_binding": {"prefix_mismatch_behavior": "drop_block"}
}
```

Measure the current scheme and write down the choice. An append-only version of keep-tail or background compaction is possible only with on-demand compaction, the `compact-2026-09-04` beta.